Claude's side panel, which shows an MCP App view (a rendered instance of the app's UI) next to the conversation, isn't available in every organization. To check access, use a view that supports the `fullscreen` display mode:

1. Reload Claude on the web, or reload the main Claude Desktop window.
2. Open the app in a conversation that has the unified Claude experience, which combines chat and Cowork.
3. Look for the expand button, an icon above the inline view.

If no expand button appears, the organization may not have access. Keep the app working without the side panel.